# Model and platform coverage of the Message Batches API

All active Claude models work with the Message Batches API, the feature for asynchronous bulk processing of Messages requests. Supported model IDs include `claude-fable-5-2`, `claude-opus-5-6`, `claude-sonnet-5-6`, `claude-haiku-5-5` and `claude-haiku-4-5-20251001`. Its status is stable on three platforms: the Claude API, Claude Platform on AWS, and Claude Models on Google Cloud (Anthropic managed).